`~/.config/anthropic/` is where four Claude API SDKs (Python, Java, Ruby and PHP) look for login profiles on Linux and macOS, whether or not `XDG_CONFIG_HOME` is set. The Anthropic CLI (`ant`) differs: once that variable is set, it uses `$XDG_CONFIG_HOME/anthropic`. An SDK on such a machine may therefore find no login after `ant auth login`, or pick up an older one. Windows has a similar mismatch for the PHP SDK before 1.11.0, which reads another folder than `ant` does. Setting `ANTHROPIC_CONFIG_DIR` to the `Config dir` from `ant auth status` resolves it.